Calling off a Claude API Message Batch, say one that was built from last week's input list by mistake, requires the batch's ID. If the submitting Ruby script saved `batch.id` at creation, that saved value identifies the batch to stop. Hand it to the Claude Ruby SDK method `client.messages.batches.cancel`. In the line below, `saved_batch_id` holds the ID recorded earlier.

```ruby
client.messages.batches.cancel(saved_batch_id)
```